**Q: I'm pitching Agent Skills to my manager. What kinds of work do they fit, for a company and for individual engineers?**

Agent Skills extend Claude through folders of instructions, scripts and resources, used on the Claude API by way of the code execution tool. They suit both audiences.

Organizations use them to apply brand formatting to documents, to structure notes and reports around company templates, and to run company-specific analytical procedures. A custom DCF analysis Skill paired with Anthropic's Excel Skill to build a financial model is one example.

Individuals use them for custom document templates, specialized data pipelines, and conventions for code generation or deployment.